Lena, a QA engineer, leaves Claude Code running while she tests hardware across the lab. She walks back to her desk every few minutes to check on it, and when she arrives she wants the screen to be showing the newest output.

Two Claude Code settings help. `agentPushNotifEnabled` lets Claude send a push notification to her phone when it decides to, so the timing of each notification is Claude's choice. `autoScrollEnabled` follows new output to the bottom in fullscreen rendering, the display mode to which that key applies.

Both keys can go in any settings file: her user file `~/.claude/settings.json`, the project's `.claude/settings.json`, `.claude/settings.local.json`, or the managed settings her organization deploys. Because these are personal preferences, Lena puts them in her user file.